**I'm new to this. The Claude API's federation issuer endpoints apparently want an "org:admin" token, and I have no idea where one comes from. How do I get it?**

There are two routes to the OAuth access token with the `org:admin` scope. One is to log in from the command line and ask for that scope:

```
ant auth login --scope org:admin
```

The other is a workload identity federation (WIF) rule, which can also supply the token. A token from either route satisfies the requirement on all five Federation Issuers endpoints under `/v1/organizations/federation_issuers`: create, list, get, update and archive. An Admin API key is not a third option, because these endpoints do not accept one.